**Setting up `.claude/rules/`**

The `.claude/rules/` directory of a project holds Claude Code's project rules as markdown files. Give each file one topic and a descriptive filename, such as `testing.md` or `api-design.md`:

```text
your-project/
└── .claude/
    └── rules/
        ├── code-style.md
        ├── testing.md
        └── security.md
```

Claude Code discovers all `.md` files recursively, so rules can be grouped into subdirectories like `frontend/` or `backend/`.